**One rule change, two delivery routes**

A marina operator runs berth-booking agents on the Claude API, and different harbors use different models. When a pier closes for repairs, every active conversation needs the new rule at once. Editing the cached system prompt would invalidate the prompt cache, so the developer needs another route.

The route depends on the model:

| Model | How to inject the instruction |
| --- | --- |
| Supports mid-conversation system messages | Append a `{"role": "system", ...}` message to `messages[]`, with no beta header |
| Lacks that support | Put a `<system-reminder>` text block in the user turn |

The first route is preferred where available, because supporting models treat the message as an operator-authority instruction, not as text from the boat owner. The second is the fallback. Neither one touches the system prompt, so the developer can branch per harbor on model support.